**Making sense of reviews and noticing quiet customers**

Scattered reviews and feedback are easier to act on once they are sorted into themes. Claude can do that sorting, write draft responses for approval, and identify customers who have gone quiet, drawing by default on Zoho Desk, Zoho CRM, HubSpot, Monday.com, Gmail, Shopify, Square, Stripe and PayPal. The skill responsible is `review-reputation`, part of Claude's Small Business plugin on Pro, Max, Ultra, Team and Enterprise plans.